**I've handled sessions, users, audio, video and chat in my Zoom Video SDK listener on Windows. Are there also events for things like phone dial-outs, file transfers or annotations?**

There are. `IZoomVideoSDKDelegate`, the SDK's C++ callback interface, includes two phone callbacks, `onInviteByPhoneStatus` and `onCalloutJoinSuccess`. File transfers are reported by `onSendFileStatus` and `onReceiveFileStatus`, each with a `const FileTransferStatus& status`. The annotation callbacks are `onAnnotationHelperCleanUp`, `onAnnotationPrivilegeChange` and `onAnnotationHelperActived`, spelled exactly that way. The Windows API reference in the partner-built Zoom plugin of Anthropic's knowledge-work-plugins repository also declares `onMultiCameraStreamStatusChanged`, `onCallCRCDeviceStatusChanged` and `onVideoAlphaChannelStatusChanged(bool isAlphaModeOn)`. All of these are pure virtual, like the rest of the interface.

```cpp
virtual void onInviteByPhoneStatus(PhoneStatus status, PhoneFailedReason reason) = 0;
virtual void onSendFileStatus(IZoomVideoSDKSendFile* file,
                             const FileTransferStatus& status) = 0;
virtual void onAnnotationHelperActived(void* handle) = 0;
```